**Referencing a Patient created in the same FHIR transaction**

An Observation may need to point at a Patient that is being created by the very same transaction Bundle. The example in Anthropic's `fhir-developer` skill, from the Claude for Healthcare plugin, solves this with a temporary label. The Observation's `subject` reference is `urn:uuid:patient-1`, and the Patient's entry declares that same string. The field that carries the label on the entry is `fullUrl`, set to a `urn:uuid:` value.

```json
{
  "fullUrl": "urn:uuid:observation-1",
  "resource": {
    "resourceType": "Observation",
    "status": "final",
    "code": {"coding": [{"system": "http://loinc.org", "code": "8480-6"}]},
    "subject": {"reference": "urn:uuid:patient-1"}
  },
  "request": {
    "method": "POST",
    "url": "Observation"
  }
}
```